**Q: I've done a few Zoom integrations, and I'd expect the endpoints for phone role targets to have a dedicated write and delete scope, separate from the ones for the role itself. Is that so?**

They share scopes with operations on the role. The granular OAuth scopes reference in the Zoom plugin, from Anthropic's knowledge-work-plugins repository, lists `phone:write:role` for two Zoom Phone endpoints: Duplicate a phone role and Add phone role targets. It likewise lists `phone:delete:role` for both Delete a phone role and Delete phone role targets. Each scope takes an `:admin` or `:master` suffix:

```
phone:write:role:admin
phone:write:role:master
phone:delete:role:admin
phone:delete:role:master
```